The Skills Over MCP Working Group produces three kinds of output: specification extensions, reference implementations, and coordination artifacts. The reason for this range is that solutions for handling agent skills over the Model Context Protocol (MCP) touch four areas, namely the protocol specification, the registry schema, SDK implementations, and client behavior.